**Device setup and credentials that rule out SSH resume**

Three setups make Claude Desktop's resume refuse a Linux or macOS SSH host, and the device's `main.log` names each in the last word of its line on whether conversations may be resumed. A credential kind that can't work on a remote host, with no launcher named in the host's managed settings, is logged as `credential_stays_here`. A device with `sshHostProgramsPreinstalled` turned on is logged as `preinstalled`. A device not configured to send requests directly to Amazon Bedrock is logged as `install_lacks_bedrock`.